An agritech company's developer wants the logs to explain why a lookup of Claude Enterprise security results came back "not found", and writes code that inspects the error text while retrying in a tight loop.

Neither step helps. Every 404 `not_found_error` from the Compliance API Security posture endpoint (`GET /v1/compliance/organizations/{organization_id}/security_posture`) has the same body, and so does a path that does not exist. A mistyped URL, a deleted organization and an organization whose Security posture page is turned off cannot be told apart from the response, so the developer has to check the path, the `organization_id` and the key's coverage separately.

A 404 should not be retried at once. It also does not mean that the organization has no failed controls, so the run should be logged as having no result and never as a clean one.